A freelancer is quoting a hotel group for a concierge bot and offers three model options. Every guest message resends the same long property handbook, and the quote spreadsheet applies one flat discount to that repeated text.

Prompt caching on the Claude API does bill reused prefix tokens at a reduced cache-read price, but the multiplier on base input price depends on the model:

| Model | Cache read |
|---|---|
| Claude Fable 5.2, Claude Fable 5.1, Claude Mythos 5.2, Claude Mythos 5.1 | 0.025× |
| Claude Opus 5.6, Claude Opus 5.5, Claude Sonnet 5.6, Claude Sonnet 5.5 | 0.05× |
| Other models | 0.1× |

The quote needs a separate read rate for each option. In dollars, Claude Fable 5.2 reads cost $0.20/MTok, Claude Opus 5.6 reads cost $0.20/MTok, and Claude Sonnet 5.6 reads cost $0.10/MTok.